**Code review: a monthly reporting script for a Claude Platform organization**

The pull request adds a script that gathers three things each month: spending, rate limits and a list of organization members. The author's description says, "Everything goes through the SDK except usage and cost, because I couldn't find methods for `usage_report` or `cost_report`. Did I miss them?"

**Comment 1, on usage and cost.** Nothing was missed. `usage_report` and `cost_report` are the legacy Usage & Cost Reports on Claude Platform. The SDKs don't include them, and they are curl-only. Before merging, confirm that the platform we run on offers them at all. The page that documents these endpoints also says which platforms do:

```bash
curl https://platform.claude.com/docs/en/manage-claude/usage-cost-api.md
```

**Comment 2, on rate limits.** The script currently reads limits from a table someone copied by hand. Replace it with the Rate Limits API, which has report endpoints for the organization and for its workspaces, and those endpoints accept filters. Details are at `https://platform.claude.com/docs/en/manage-claude/rate-limits-api.md`.

**Comment 3, on the member list.** Using the SDK here is fine. Members, along with invites and keys, are managed by the Admin API, Claude Platform's interface for organization management, and it works from the SDKs and from the CLI. Check the credentials against the authentication guidance in `https://platform.claude.com/docs/en/manage-claude/admin-api.md`.

**Comment 4, on completeness.** The script makes one list call and treats the result as the whole membership. The Admin API reference at `https://platform.claude.com/docs/en/api/admin.md` covers pagination as well as each endpoint's parameters and responses. Read how pagination works there and handle it before this ships.